The remote server of a Claude Desktop SSH remote session keeps the most recent output of each running Claude Code engine in a 16 MiB buffer while Claude Desktop is disconnected. On a Linux or macOS host, if Claude Desktop stayed open, it rejoins the running engine when it reconnects. If it can't load the whole conversation, the session shows "Some output produced while you were disconnected may be missing here."